**Reading or changing one federation issuer in the Claude API**

Changing an existing federation issuer in the Claude API uses the `POST` method, sent to the same address that retrieves the issuer with `GET`. That address ends in the issuer's ID: `/v1/organizations/federation_issuers/{federation_issuer_id}`. Either call belongs to workload identity federation management and needs an `org:admin` OAuth access token rather than an Admin API key. The retrieval is named Get Federation Issuer and the change is named Update Federation Issuer.